**Why people might be unable to add plugins from a marketplace**

People on a third-party Claude Desktop deployment could be blocked from adding plugins if the marketplace's list changed while a related value stayed the same. The warning dates from version 19.39161.1 of December 17, 2026, which improved the Plugins page for marketplaces with `source` set to `url`. In that release every plugin appeared together, one broken plugin stopped concealing the rest, and a download happened only upon adding or policy installation. The value to refresh with each list change, wherever it had been set, was `manifestSha256`.